To have code checked by a reviewer that never saw it being written, start a second Claude Code session in the same checkout as the one that wrote it. If the first session built a rate limiter, point the second at `@src/middleware/rateLimiter.ts` and ask for a review. Its findings then go to the writing session, either by you copying them over or by asking the reviewing session to send them. This is the independent reviewer pattern.